**Mixing approaches when a Claude model is deprecated**

One user facing a Claude model deprecation might lean on projects with custom instructions, while another relies on early testing plus memory and past-chat search. Both are reasonable, because a given method may not fit a given situation. Experimenting to find a workable mix is what Anthropic encourages, and it expects a blend to ease the change in most cases. These methods make up Anthropic's recommended strategies for adapting to model transitions.